A stream goes quiet while Claude is writing a tool argument, and then several chunks of partial JSON come through in `content_block_delta` events. This pattern does not by itself indicate a stalled request to the Claude Messages API. The gap can be the time the model spends generating the value, since the API holds back a key and its value until both are complete. That buffering of `input` is the default for streamed `tool_use` blocks.